**Q: `started_by_user.email_address` is null every time I pull a remote session's transcript. Bug?**

That is expected behavior. The Compliance API's messages endpoint for remote sessions, the one that returns transcripts, does not resolve email addresses, so `started_by_user.email_address` is always null in its responses. (`started_by_user` is the person who initiated an agent-owned session.)

To get the address, call List remote sessions (`GET /v1/compliance/apps/sessions/remote`) and read the same field on the matching session. The list fills in the email for users who are still members of an organization your key may read. For someone who no longer is, the list also gives a null email, while `started_by_user.id` remains set.